**Send the bucket and the review switch together**

Two settings belong in one Claude Admin API request when a workspace moves to your own Google Cloud Storage bucket: the storage itself, and the switch that disables Anthropic Human Review, which attaching doesn't flip for you. With the Python SDK:

```python
client.beta.organization.workspaces.update(
    "wrkspc_01AbCdEfGhJkLmNpQrStUvWx",
    inference_data_privacy={
        "safeguards_storage": {
            "type": "external",
            "external_storage_id": "estrg_01SDCCSbTxrXDpWc1phhtcfK",
        },
        "human_review": {"type": "disabled"},
    },
    betas=["efs-2026-10-01"],
)
```

Including `human_review` this way resolves `human_review_on_with_external_storage`. If you still need Anthropic's approval to turn the review off, the code you see is `approval_required`. Both errors belong to Enterprise Frontier Safeguards (EFS), in beta.